A security architect objects to relying on a single check between an AI agent and the company's connected systems. He asks what else a business can place in the path.

Gusto offers an example of defense in depth, meaning several protective layers working together. The SMB technology company uses auto mode in Claude Code, where a classifier evaluates each action and blocks those that look potentially harmful. According to Anthropic's article of August 7, 2026, Gusto also routes its MCP traffic, the traffic between agents and its MCP servers, through a governed proxy layer. That layer has tool guards and prompt inspection. As a result, agents work with tightly scoped permissions before auto mode ever weighs in.

The order answers the architect's objection: at Gusto, permissions are narrowed first, and the classifier then judges actions within that narrowed scope.